**`/install-github-app` quits immediately on my GitLab repo**

*I figured it would work with any git host. It printed a notice and exited. Bug?*

That is the intended behavior. The Claude Code command `/install-github-app` works only with github.com repositories. When your repository's git remote is on gitlab.com or bitbucket.org, it prints a notice and exits instead of starting setup.

On a github.com repository, the command installs the Claude GitHub App. It walks you through selecting a repo and configuring the integration, and includes an optional step to set up GitHub Actions workflows and secrets. If your aim is to run Claude Code from GitLab pipelines, that is handled through GitLab CI/CD instead of this command.